**Message threads with Claude on Google Vertex, in TypeScript?**

Hi all, I'm fairly new here. My team calls Claude through Google Vertex with Anthropic's TypeScript SDK, and a colleague told me about message threads. We have the Vertex package pinned at 1.0.0. Is that recent enough?

**Answer:** You are one release short. API support for message threads was added to the Anthropic TypeScript Vertex SDK in version 1.1.0, released on 2026-10-22, one day after 1.0.0 shipped on 2026-10-21. Move your pin to 1.1.0 or later. The 1.1.0 release listed message threads as its single feature and flagged no breaking changes.